How quickly a site must tell the sponsor about an adverse event depends on whether it is serious. Once the site knows an event meets serious adverse event (SAE) criteria, it has 24 hours to phone or email the sponsor's safety contact, even with incomplete details; the full SAE form is due in 24-48 hours, with further updates until the event resolves. Non-serious events wait for the routine data transmission, usually weekly or monthly, which the sponsor watches for trends and signals. This scheme comes from the clinical-trial-protocol skill in Anthropic's anthropics/healthcare repository.